The volunteer who maintains a food bank's donation tracker, written in Go, wants the smallest working definition of a coding helper before adding anything fancier.

With Claude Managed Agents, that definition is an agent, created by `client.Beta.Agents.New`. The minimal version fills four fields of `anthropic.BetaAgentNewParams`. `Name` is a plain string, `Model` is a config struct holding the model ID, `System` is wrapped in `anthropic.String`, and `Tools` is a slice of `anthropic.BetaAgentNewParamsToolUnion`:

```go
agent, err := client.Beta.Agents.New(ctx, anthropic.BetaAgentNewParams{
    Name:   "Coding Assistant",
    Model:  anthropic.BetaManagedAgentsModelConfigParams{ID: "claude-opus-5-6"},
    System: anthropic.String("You are a helpful coding assistant."),
    Tools:  tools, // []anthropic.BetaAgentNewParamsToolUnion
})
if err != nil {
    panic(err)
}
```

Here `tools` holds the agent toolset entry with its permission policy and web switches. Agents are persistent, so the volunteer runs this once during setup, stores `agent.ID`, and keeps the call out of the request path.